Someone who wants Claude to search the charts, explorers and articles published by Our World in Data, retrieve the data and metadata that sit behind them, embed a chart, and credit the original sources can find agent skills for those jobs in the Claude marketplace. The plugin that offers them is itself called Our World in Data, and its listing is at claude.com/marketplace/plugins/our-world-in-data.